**Decision Guide: Matching a PayPal Question to a Part of the PayPal Plugin for Claude**

The PayPal plugin for Claude contains slash commands and skills that each address a different need. The situations below point to the matching component.

**An API call returned an error code or message.** The command for this case is `/explain-error`. It explains a PayPal API error code or message and supplies actionable solutions.

**The integration has a problem that needs diagnosis.** Use `/doctor`. It scans three things, namely the codebase, the environment and the API usage patterns, in order to diagnose PayPal integration issues. After the scan it offers targeted fixes.

**Information about the sandbox itself is needed.** `/sandbox` displays PayPal sandbox setup, credentials and developer dashboard resources.

**A test account or testing advice is needed.** `/test-accounts` shows PayPal sandbox test accounts and gives scenario-specific testing tips.

**The question concerns a PayPal development topic.** The skill paypal-routing routes PayPal developer questions. Its listed topics are PayPal payments, subscriptions, checkout, invoices, disputes, webhooks, BNPL (buy now, pay later), Venmo, SDK v5 and v6, Fastlane, Braintree Fastlane, braintree-web and accelerated guest checkout.

The choice between `/explain-error` and `/doctor` depends on the starting point. The first works from a specific error code or message, and the second works from a scan of the developer's code, environment and API usage.